Ingrid consults for several clients, and her workstation has collected sign-in settings from different projects. One morning Claude Code showed a message containing `this computer's history stays with an organization's sign-in`, and she was unsure which account it wanted.

The message comes from the policy of a Claude Enterprise organization, and recovery takes two stages in a fixed order. First Ingrid clears the competing configuration. She unsets any other credential setting or cloud provider setting, and she also unsets any gateway setting. Both groups need attention, so she checks for a gateway setting even after the credentials are cleared.

Then she signs in. The sign-in has to be to the particular Claude Enterprise organization whose policy caused the message. With several client accounts to choose from, Ingrid identifies that organization and signs in to it.